An administrator at a manufacturer on Claude Enterprise assumed that employee-built workflows would wait for her approval. Then one appeared for everyone without her seeing it.

Her organization had never chosen a Publishing setting, the policy for user-submitted skills and plugins, so a default applied. On Enterprise plans, Publishing starts as "Open" if Skill and plugin security scanning is on, or if "Share with organization" was already turned on. All other Enterprise organizations start at "Requires review". Organizations that already chose a setting keep it.

Under "Open" with scanning on, published items are listed in the library once they pass the automatic scan, without waiting for owner approval. To review every submission, she selects "Requires review" under "Publishing" in the "Policy" tab of Organization settings > Plugins & skills.